Not every Claude model supports programmatic tool calling, and that matters for anyone sending a `_20260209` web search or web fetch tool through the Claude API. On a model without that support, a tool left at its default is refused with a validation error, and the error names the fix. The tool has to be limited to direct calls from Claude, which is done by writing `"allowed_callers": ["direct"]` on the tool object, next to `"type": "web_search_20260209"` and `"name": "web_search"` in the search case.